**Blocking from plain shell**

Omar writes small shell scripts and dislikes assembling JSON in Bash. He wants Claude Code to keep working when his test suite fails, and he wants Claude told why.

A Claude Code `Stop` hook runs when the main agent finishes responding. `Stop` and `SubagentStop` hooks can block with JSON that carries a `reason`, but an exit code also works. A hook that exits with code 2 routes the same way as `reason`: Claude receives the stderr message as the explanation for why it should continue.

```bash
#!/bin/bash
if ! npm test > /dev/null 2>&1; then
  echo "Tests are failing. Fix them before you stop." >&2
  exit 2
fi
exit 0
```

The `>&2` matters, because stderr is what Claude receives. If the tests might never pass, Omar should also check the `stop_hook_active` input field, which is `true` when Claude Code is already continuing because of a stop hook.